`refusal_stop_details.category` is the field that the Claude API reference lists on `messages` for the category of a refusal, meaning the kind of safeguard concern behind a declined request. Its values are shared with two other fields on Claude Platform: `trigger.category` on a `fallback` block and `stop_details.category` on a Managed Agents idle event. The list is open, and more values can be added.